The `$options` parameter, declared as `?RequestOptions $options = null` in third position, gives an Anthropic PHP SDK middleware access to request options such as `fallbackState`. The SDK passes an `Anthropic\RequestOptions` object that merges the client's options with those of the call. Every middleware and every retry of the request shares that object, so treat it as read-only.

```php
use Anthropic\RequestOptions;
use Psr\Http\Message\RequestInterface;
use Psr\Http\Message\ResponseInterface;

$middleware = function (RequestInterface $request, \Closure $next, ?RequestOptions $options = null): ResponseInterface {
    // read $options here; do not modify it
    return $next($request);
};
```